**Q: Should I limit my evaluation questions to things I know my MCP server's tools can actually handle?**

No. The MCP Server Evaluation Guide in Anthropic's mcp-builder skill says not to let the MCP server restrict the kinds of questions you create. It asks for challenging and complex questions, and it accepts that some of them may not be solvable with the tools the server offers. Questions may also demand specific output formats; the guide's examples are datetime versus epoch time, and JSON versus Markdown. Completing a question may take dozens of tool calls.